Priya builds a desktop app that calls a video-rendering tool on an MCP (Model Context Protocol) server. Renders run for a long time, so the server answers `tools/call` with a task handle, an ID for work that finishes later. For her Stop button she reused `notifications/cancelled`.

That is the wrong message for a task. The MCP Tasks Extension (SEP-2663, a Final Extensions Track proposal created 2026-04-27) says `notifications/cancelled` MUST NOT be used for task cancellation. To signal intent to cancel an in-progress task, the client sends a `tasks/cancel` request whose params hold the `taskId` string:

```json
{
  "jsonrpc": "2.0",
  "id": 7,
  "method": "tasks/cancel",
  "params": { "taskId": "786512e2-9e0d-44bd-8f29-789f320fe840" }
}
```

The request expresses intent only, and the server decides whether to honor it. SEP-2663 records the design as accepted, and the current MCP specification is authoritative for later changes.